"Native Video SDK Multi-Platform Delivery", a guide in the partner-built Zoom plugin for Claude, recommends a delivery model with four steps for a Zoom Video SDK product on Android, iOS, macOS, and Unity:

1. Standardize the backend token service contract.
2. Keep the session state machines consistent across platforms.
3. Version-lock each platform release and run compatibility checks before rollout.
4. Maintain per-platform fallback plans for APIs that are renamed or deprecated.

The guide's overall goal is to keep token auth, session behavior, and upgrade policies aligned.